`sandbox.failIfUnavailable` is a setting introduced in Claude Code 2.1.83. It governs one situation: the sandbox is enabled but cannot start. With this setting, Claude Code, Anthropic's agentic coding tool, exits with an error in that case. The behavior it replaces is continuing to run unsandboxed after the sandbox has failed to start.